**Four misreadings of empty, short and numeric fields in Claude Tag rule events**

The Activity Feed events `ccr_agent_proxy_rule_created` and `ccr_agent_proxy_rule_updated` describe Claude Tag domain entries. The Claude Tag API is a beta for Claude Enterprise organizations. Several fields in these events mean something other than what a quick look suggests.

**1. "`ports` is empty, so the entry covers no ports."** The opposite holds: an entry that matches all ports is reported with nothing in `ports`. A populated list has its own caveat, because `ports_truncated` set to `true` means a long list was cut.

**2. "`methods` is empty, so the entry matches every method."** That is one of two explanations. The field holds the entry's methods and is empty for an entry that matches all of them. It is also empty for any change at all when the organization uses a customer-managed encryption key or couldn't be checked for one.

**3. "A host missing from `hosts` isn't on the entry."** Check `hosts_truncated` first. When it is `true`, the feed shortened a long list, and the host might be among those left out. A completely empty `hosts` field can have the same encryption key cause as an empty `methods` field. Those events keep their IDs, but the details of the change are omitted.

**4. "`path_pattern_count` is a summary, and the patterns are somewhere else in the event."** The number is all the event says about path patterns. A value of `3` means the entry has three of them. The text of a path pattern or path prefix is in no rule event and no credential event, so the current wording has to come from reading the domain entry itself.